Code that always writes an error flag into tool results breaks once async tools are added to a Claude Messages API request. The block below reports success in two ways, and the API rejects it before calling Claude:

```json
{
  "type": "tool_result",
  "tool_use_id": "<id of the tool_use block>",
  "status": "completed",
  "is_error": false,
  "content": "Report generated."
}
```

Only `status` should stay. Delete the `is_error` line, and when the work has failed, use `"failed"` as the value of `status`. The 400 response for the block above reads `` `status` and `is_error` cannot be sent together ``.